A network technician at a manufacturing company guards the log server with a firewall that admits only a short list of known addresses. The server has a proper public `https://` hostname on port 443, yet activity from Cowork sessions running in the cloud never arrives.

The firewall rule is the thing to check. With Cowork monitoring, the OpenTelemetry export for Team and Enterprise plans, events from cloud sessions come from Anthropic's servers. If a firewall in front of the collector filters requests by IP address, it must allow all of Anthropic's outbound IP addresses. The technician adds the complete set to the allow rule. Because the collector is reachable from the public internet, she also configures it to require authentication, with a send-only credential entered in **OTLP headers** in **Organization settings > Data and privacy**.